**Hi! Five of us share a workspace on Claude Platform. Does each person have to upload the team's Agent Skill separately before using it in API calls?**

One upload is enough. The Skills API distributes Skills at the workspace level: a Skill uploaded through the API is available to all members of that workspace. The Skills API offers endpoints for upload, versioning and management, so one teammate can publish the Skill and the other four can use it.

Two limits apply. Sharing works differently on Claude Models on Google Cloud (Anthropic managed), so don't assume workspace-wide availability there. The upload also covers only the API, because custom Skills uploaded that way don't appear on claude.ai or in Claude Code.